# How to declare a tool with the Rust `rmcp` SDK

These steps wire up a Model Context Protocol (MCP) tool in Rust, using the weather server built on `rmcp` 3.4 as the model.

**1. Describe the input.** A tool's arguments are a struct that derives `serde::Deserialize` and `JsonSchema`. The alerts tool takes one string, a two-letter US state code such as CA or NY. The forecast tool has its own struct, `MCPForecastRequest`, with `latitude: f32` and `longitude: f32`.

```rust
#[derive(serde::Deserialize, JsonSchema)]
pub struct MCPAlertRequest {
    /// Two-letter US state code (e.g. CA, NY).
    state: String,
}
```

**2. Declare the server struct.** It derives `Clone` and has a `tool_router` field of type `ToolRouter<Weather>`.

**3. Annotate the impl block** with `#[tool_router(router = tool_router)]`, and fill the field in `new()` by calling `Self::tool_router()`.

**4. Mark an async method with `#[tool(...)]`.** Give it a `description` and an `output_schema`. The function `schema_for_output::<T>()` builds the JSON Schema that the tool advertises for its results, and here `T` is `Vec<Alert>`, a list of the server's alert struct.

**5. Unwrap the arguments.** `Parameters` wraps what the client sent. Destructure it in the signature, and return `Result<CallToolResult, ErrorData>`.

Steps 2 to 5 together look like this:

```rust
#[derive(Clone)]
pub struct Weather {
    tool_router: ToolRouter<Weather>,
}

#[tool_router(router = tool_router)]
impl Weather {
    fn new() -> Self {
        Self {
            tool_router: Self::tool_router(),
        }
    }

    #[tool(
        description = "Get weather alerts for a US state.",
        output_schema = schema_for_output::<Vec<Alert>>()
    )]
    async fn get_alerts(
        &self,
        Parameters(MCPAlertRequest { state }): Parameters<MCPAlertRequest>,
    ) -> Result<CallToolResult, ErrorData> {
        // tool body: `state` is a plain String here
    }
}
```